**Q: I'm on Windows and never touched the Claude Code plugin's network options in IntelliJ IDEA, so it only listens on localhost, correct?**

Not on Windows. There the JetBrains plugin's **Accept connections from all network interfaces** setting is on by default, so the port of its `ide` MCP server is reachable from your local network. When Claude Code connects over the network, session traffic and the auth token travel in cleartext.

Turn the setting off under **Settings → Tools → Claude Code [Beta] → Networking (Advanced)** and restart the IDE, unless Claude Code can't reach the IDE over loopback, as happens with WSL2's default NAT networking. On WSL2, switch to mirrored networking (Windows 11 22H2 or later) before turning it off.